**Q: I assumed every request a Claude Code session sends with our cloud credentials produces a token exchange event in the Compliance API. We see many requests and few events. Are we losing data?**

That gap is expected, because the assumption is off. `GET /v1/compliance/activities` records one `ccr_agent_proxy_anthropic_oidc_token_exchanged` event per exchange call, meaning each time the Claude Code agent proxy trades a minted identity token for short-lived cloud credentials. The proxy keeps an exchanged-credential cache. A request served from that cache does not exchange again, so it adds no event of this type.

Exchange events therefore count exchanges, not requests. For per-request detail about the traffic those credentials were injected into, read the agent proxy network events.